**Claude has edited several files in `apps/web/`, yet that folder's skills never loaded. I even turned the sandbox off mid-session. What am I missing?**

The sandbox is the cause, and switching it off isn't enough without a restart. Nested skills are those in a subdirectory's `.claude/skills/` folder, and Claude Code normally loads them the first time Claude reads or edits a file in that subdirectory. While the sandbox is on, and until you restart Claude Code after turning it off, that load doesn't happen.

You have two ways to use the skills anyway. Start Claude Code inside the subdirectory, or move the current session there with `/cd`, which adds the new directory's project skills on v2.1.246 or later:

```text
/cd apps/web
```